**Our reviewers read the actual files of flagged plugins. Which endpoint returns them, and when does an old review go stale?**

The Claude Enterprise Plugins API returns the served version's files as an archive:

```
GET /v1/organizations/plugins/{plugin_id}/versions/{served_version_id}/content
```

Take `served_version_id` from the plugin object. Like the other `GET` endpoints, this one accepts the `read:plugins` scope on an Enterprise Admin API key.

A version's files never change, so a version that your team has already reviewed can normally be skipped. The exception is a change in its `content_scan`, the scan result, since the review: in that case, look at the version again. If every scanned plugin in a response reads `scan_unavailable`, don't count that result as a change.